**Is any Managed Agents sub-feature HIPAA-eligible?**

No. The ineligibility for HIPAA spans all sub-features of Claude Managed Agents (beta), so attaching memory stores to sessions in a self-hosted sandbox falls under it too. Zero data retention (ZDR) has an exception for self-hosted Managed Agents under Legacy ZDR, while the HIPAA status lists none. Both statuses apply to the endpoints for agents, sessions and environments: `/v1/agents`, `/v1/sessions` and `/v1/environments`.